After a week of location shoots, a video producer named Kenji has a string of purchases on his company card, some still in draft, and a folder of receipts. He wants to check the charges and correct the drafts.

His studio runs its cards through Light, a finance platform for company spend, bills, cards and accounting. With the Light connector from the Claude marketplace, he can ask Claude to look up cards and card transactions and to edit draft transactions. The listing's editing ability is stated for drafts. Four listed tools deal with cards:

- `get_card_details`
- `get_card_transaction_details`
- `modify_draft_card_transactions`
- `attach_card_transaction_receipt`

Kenji first connects Light to Claude, then asks in ordinary words, for example, "Look up my card transactions from the shoot." The work stays scoped to his account and permissions.